`server.sh`, in the `bot/` directory of the Agent Battle workshop (anthropics/cwc-workshops), downloads the Minecraft server and launches it in offline mode. The `server/` directory next to it is created on first run and holds the server jar, the world and `eula.txt`. The layout lists the two like this:

```
bot/
  server.sh       # downloads + launches MC 1.20.4 server, offline-mode
  server/         # created on first run (jar, world, eula.txt)
```